**One briefing from two skills: how report-pack divides its work**

The `report-pack` skill belongs to Anthropic's Small Business plugin, published in the GitHub repository anthropics/knowledge-work-plugins. It delivers a business owner's recurring report by chaining two other skills, and several of its rules keep Claude from redoing their work.

The first skill in the chain is `report-builder`. It owns the spec (the definition of what the report contains), the math and the workbook. Because that ownership is already settled, `report-pack` tells Claude not to rebuild any report logic of its own.

`report-builder` also stores saved definitions of packs the owner has already described. On every run, Claude is told to check for a saved definition first. When one exists, the owner is never interviewed again about that pack. Only a brand-new pack gets a confirmation, and it gets one.

The second skill is `business-pulse`, which supplies context for the same period: cash, sales trend, pipeline, a watch list and the one thing needing attention. Those numbers belong to `business-pulse`, and `report-pack` instructs Claude not to recompute them. The stated reason is that this keeps "one set of figures."

Although two skills produce the material, the owner receives it together. The skill forbids sending the pack and the pulse as two messages and sums up the rule as "One briefing, one read." The single message carries the pack summary first, then the pulse in two or three lines, then the workbook.